Negative instructions, meaning prompt text that tells the model what not to do, tend to be the weaker tool for controlling verbosity in Claude Opus 4.8. The same holds for negative examples. When a particular habit such as over-explaining shows up in the output, additional instructions can prevent it, and positive examples that show the appropriate level of concision tend to be the more effective choice.